Building Readiness is the lowest band in the scoring guide of Anthropic's retail AI readiness matrix, part of the Enterprise AI Transformation Guide for Retail. A retailer lands in it with a total of 8-15 points across the matrix's eight dimensions, each scored from 1 to 6. The guide recommends that these retailers secure executive sponsorship and unify their customer data before launching a single controlled pilot.